Beatrix plans events for a nonprofit. Preparing a gala recap means pulling from a folder of budgets, a folder of vendor paperwork, and a loose notes document. She has a shortcut that starts a Claude session with one folder attached, and she has been adding everything else by hand.

One link can carry all of it. In Claude Desktop, the deep link `claude://cowork/new` opens a new Claude Cowork session, and its optional `folder` and `file` parameters each take an absolute path to attach. Either parameter can be repeated to attach more than one item:

```
claude://cowork/new?folder=%2FUsers%2Fme%2Fbudgets&folder=%2FUsers%2Fme%2Fvendors&file=%2FUsers%2Fme%2Fdocs%2Fnotes.md
```

The paths must be URL-encoded, so each slash is written `%2F`. Claude Desktop asks Beatrix to confirm each folder before it's used. Repetition works differently for Claude Code: the link `claude://code/new` currently applies only the first `folder` value.